**Q: We run Claude Enterprise on claude.ai and I'm tired of handling people changes by hand. Can any of that be scripted?**

Yes. The Admin API has user management endpoints that let a Claude Enterprise (claude.ai) organization manage its people programmatically. With them you can:

- list members and find one by email address
- change a member's role
- remove a member, or sign them out everywhere while keeping them in the organization (sign-out is in beta)
- send invites and withdraw them
- manage your enterprise's groups and who belongs to each
- read the organization's custom roles

All of these sit under `https://api.anthropic.com/v1/organizations/`, and each call needs an Enterprise Admin API key whose scope matches the request. Custom roles are the read-only item on that list: a script can inspect them but cannot edit them.